Real-time web access for Claude is what one connector in the Claude marketplace sets out to provide. That connector presents itself with the line "Connect your AI agents to the web," and its name is Tavily. Anyone looking for it will find the Tavily listing at the address claude.com/marketplace/plugins/tavily-connector.